Thirty days is the cure period for a licensee who receives a first violation notice under the GPL: curing prior to 30 days after receipt restores the license from that copyright holder permanently. The rule applies only if the holder gave notice by some reasonable means and the licensee has never before received a notice of violating the License, for any work, from that same holder. It comes from section 8 ("Termination") of the GNU General Public License v3.0, the license listed for FFmpeg 7.0.2 in the THIRD_PARTY_NOTICES.md file of the anthropics/skills repository on GitHub.